**We use Claude Code with Anthropic Console API keys, so channels are always allowed for us. But they stopped working right after IT rolled out managed settings. Is this a bug?**

This is expected behavior, and "always" is the mistaken part. Claude Code allows channels by default for Anthropic Console accounts that authenticate with an API key, but that default lasts only while the organization has no managed settings. Once managed settings are deployed, Claude Code blocks channels on those accounts too, until the managed settings turn them on explicitly.

Ask IT to add this key to `managed-settings.json`:

```json
{
  "channelsEnabled": true
}
```

`channelsEnabled` is a managed-only key, so adding it to a user, project or local settings file won't restore channels.